**I typed `claude --debug mcp,startup` and I'm still getting debug output for everything. Is the filter broken?**

The filter works, but only when you attach it with an equals sign. Claude Code's `--debug` flag enables debug mode with optional category filtering, and the filter binds only in the `=` form. When you separate it with a space, as you did, debug mode turns on without any filtering.

Write it like this instead:

```bash
claude --debug='mcp,startup'
```

A filter can also take a `!` prefix:

```bash
claude --debug='!mcp'
```

Since the filter is optional, a bare `claude --debug` is valid too and simply enables debug mode.